The Rate Limits tab is part of Anthropic's Developer Console and was added on June 27, 2024. It shows a developer's current Claude API rate limits. The tab launched on the same day as the Usage and Cost tabs, which cover API usage and billing.